Stripping of previous thinking blocks, on models such as Claude Haiku 4.5, means that thinking is produced in a turn's output phase and then left out of later input. The next turn receives the system prompt, the earlier messages and the text response, without the thinking block. No cleanup code is needed: blocks that are passed back unchanged are removed by the Claude API, which saves token capacity for conversation content. Tool use is a special case, where the thinking block is returned with its corresponding tool results.